Tooltips are the last item on a ticket for an image-captioning product that calls the Claude API. Its admin page lists Anthropic activity records, and the developer has placeholder text reading "viewed" for every explanation value, including two that she hasn't looked up.

Those two need different wording. Access Transparency reports events on the Compliance API Activity Feed with a `reason_code`, and two of its four codes describe content being preserved, meaning kept beyond the standard retention window. `policy_violation_investigation` means that content was preserved during a Trust and Safety policy-violation investigation. `csae_report` means that content was preserved as evidence for a child safety (CSAE) report. She writes "preserved" in both tooltips and leaves "viewed" for the other two codes, `safety_review` and `incident_response`. Preservation itself appears in the feed as an event of type `cmek_preserve`.